A travel-itinerary platform covers Claude costs for some agencies, while others pay from their own Claude organizations. Finance asks for two columns per agency: what the platform spent, and what the agency's traffic comes to at list price.

With Linked billing in Claude Platform OAuth (beta), the cost endpoint of the Usage and Cost Analytics API supplies both, called with an Admin API credential and grouped by `user_profile_id`.

| Field | Platform's organization pays | Linked customer pays |
| --- | --- | --- |
| `amount` | The request's cost | 0 |
| `list_amount` | The list price | The list price |

The spending column comes from `amount`, which is the same measure as **Your spend** on the Claude Console's User profiles page. A request billed to the agency contributes 0 there. The second column comes from `list_amount`, which carries the list price whichever side paid for the request.